**Voice settings for Claude's voice mode**

Voice settings control which voice Claude speaks with in voice mode, its spoken conversation feature. Several voices are offered when voice mode first starts, and each language has its own. To change the choice later on the web and desktop, open Settings > Capabilities and scroll down to Voice settings, or use Settings > General if Voice isn't there. Clicking an option plays a preview, and a second click stops it. On mobile, tap the gear in the top right corner during voice mode to set voice and speed; on iPhone the gear is at the bottom left in some chats.